**How the `pptx` skill reads a slide description**

`pptx`, the Anthropic-managed PowerPoint skill used through the beta Messages API with code execution, builds slides from a prose description of each slide's title, subtitle and chart data. The Claude Cookbook Skills tutorial (October 14, 2025, default model `claude-sonnet-4-6`) describes a title slide reading "Q3 2025 Results" with the subtitle "Acme Corporation", then a "Quarterly Revenue" slide with a column chart of Q1 $12M, Q2 $13M and Q3 $14M. The example stops at 2 slides and 1 chart on purpose, to minimize generation time.